# Troubleshooting: the status looks fine, but an EFS bucket may have stopped working

**Applies to:** customer-owned storage buckets used with Enterprise Frontier Safeguards (EFS, beta). The Admin API fields below apply to Amazon S3 buckets.

**Symptom:** The Claude Console shows **Active** for a bucket, or the Admin API returns `healthy` as `true`, yet you suspect that the bucket no longer works.

**Cause 1: checks are periodic.** Anthropic checks a bucket before a workspace first uses it. It also runs a check once a day on every bucket that a workspace uses and on every bucket shown as **Draining** (formerly used by a workspace, not used now).

**Cause 2: a check can be inconclusive.** When the daily check reaches no conclusion, neither the status nor the last-checked time moves, even if the bucket is broken. In the Admin API, `healthy` (passed the latest check) and `last_checked_at` (when that check ran) keep their old values, so `healthy` can read `true` for a bucket that has failed.

**Cause 3: a pass doesn't cover everything.** The daily check can pass while the bucket's IAM roles for Transcripts and Safety Cases are failing.

**Cause 4: draining buckets keep their label.** A **Draining** bucket remains **Draining** after a failed check.

**What to do:** For an Amazon S3 bucket, don't depend on `healthy` and `last_checked_at` alone. While you send requests, watch whether new objects arrive under `slab/` or `safeguards-data/slab/`.

**Look for email too.** After a failed check, including on a **Draining** bucket, Anthropic usually emails the organization members who can manage encryption keys. On Claude Models on Google Cloud (Anthropic managed) and on Claude Platform on AWS, the message usually goes to the person who completed the organization's setup.